**What identity and access controls come with Claude Enterprise?**

Claude Enterprise, Anthropic's plan for deploying Claude to a workforce, covers three areas of identity and access. For sign-in, it has single sign-on (SSO) and domain capture. For provisioning user accounts, it supports directory sync through SCIM as well as JIT (just-in-time) provisioning. For deciding what each person may do once they are in, it has role-based access control, where admins define groups, roles, and capabilities. Those definitions govern exactly which people can use which products and connectors.